**A user shared a spreadsheet and my Inference hooks scanner never saw most of its text. How?**

There are two likely reasons. First, document text can reach your AI security server in an `attachment`, a `text`, or a `tool_result` block, so read all three. In Python:

```python
def block_text(block):
    if block["type"] in ("text", "attachment"):
        return block.get("text") or ""
    if block["type"] == "tool_result":
        return block["content"]
    return ""
```

Second, Claude may have been given only the attachment's file path. The transcript then holds just the text that tools return from that file, and nothing else of its contents. Note that an attachment's `text` can be `null` when no text is available. Inference hooks are a Claude Enterprise feature.